**Q: I assumed Claude's monthly recap was a desktop thing. Do I have to get to my laptop to look at it?**

Your phone works too. The monthly recap, Claude's overview of your usage patterns, is available in Claude for iOS and Claude for Android. To open it:

1. Tap the menu button at the top left.
2. Tap your picture or initials at the bottom of the menu, which opens Settings.
3. Tap "Reflect."

The recap is offered on Free, Pro, Max, and Ultra plans and not on Team or Enterprise plans, and it only appears when memory is turned on. Because the rollout is gradual, some users won't see it yet and should check again later.